**Q: After my client calls `server/discover`, how does it know which MCP version to speak?**

Read `supportedVersions` in the `DiscoverResult`. In the Model Context Protocol (MCP) 2026-07-28 specification, this required field is an array of strings naming every MCP protocol version the server can handle. Your client should pick one entry from that array and use it in the requests that follow. Suppose the server returns this fragment:

```json
"supportedVersions": ["2026-07-28"]
```

With a single entry, the choice is `"2026-07-28"`. When several versions appear, the selection is the client's to make, and it should come from the list the server advertised.